**`tool_use_id` links delayed output to the original call**

`tool_use_id` is the field that matches a late result with its async tool call on the Claude API. After a call has been answered with a running result, the application adds another `tool_result` block to its next `user` message and sets this field to the earlier call's ID. A final result needs no `status`:

```json
{
  "type": "tool_result",
  "tool_use_id": "toolu_01",
  "content": "Index rebuilt."
}
```